Tool search left triage accuracy in the same range in Anthropic's August 19, 2026 measurement on Claude Sonnet 5. Accuracy meant an exact match between the agent's label and the gold label for each of 20 issues. Each configuration ran three times, and the added tool definitions were real ones taken from public MCP servers. Whether those definitions were all loaded or marked `defer_loading`, every run got 15 to 18 issues right. No run called a catalog tool or the tool search tool, since the agent's two own tools handled every call.